**I'm assuming that since Cyera gave all its employees Claude and plugged it into Snowflake, anybody there can pull any table. Is that how it works?**

No. According to Steve Klementowski, VP of AI at Cyera, access to the Snowflake data connected to Claude is limited in two ways. First, Cyera has one schema per department, which lets the company control which tables each department gets. Second, it implemented what Klementowski called role-level security, so that people can't see data outside of their region. Everyone at Cyera does have Claude access, but the tables an employee can reach depend on that person's department, and the data visible depends on the region.